Because `max_tokens: 0` permits no reply, a Claude API request carrying it has only one possible job, which is writing the prompt cache before real requests need it (a pre-warm). The API runs prefill, the step that reads the prompt, stores the prefix at the `cache_control` breakpoint and returns `content: []` with `stop_reason: "max_tokens"`. This unambiguous intent is one reason to choose it over the older `max_tokens: 1` workaround, which did generate a token of output.